**Design Note: Promoting a Workshop Breakout Agent to Real Use**

**Context.** During Anthropic's Agent SDK workshop (anthropics/agent-sdk-workshop), our team worked on a breakout agent written with the Python Claude Agent SDK. Like every tool in that workshop, its tools serve mock data. We now want an agent that works with our real Salesforce records.

**Decision.** We keep the breakout and do not start from an empty project. Exchanging its mock tools for real integrations is what turns a workshop breakout into a real agent. Tools in the Python SDK are declared with the `@tool` decorator, and that contract is identical for mock and live implementations, so the change is confined to each tool's implementation. The agent code around the tools stays as it is.

**Reference material.** For comparison we will use the cookbook agents, found in the `claude_agent_sdk` directory of the anthropics/claude-cookbooks repository on GitHub. The workshop recommends them as a starting point for real Agent SDK projects and describes them as production-shaped reference implementations. We will read them before wiring up the first integration.

**Vocabulary for review.** Design discussions will be framed around three primitives:

| Primitive | Meaning in the Agent SDK |
|---|---|
| Tool | A capability that the model chooses to call mid-turn |
| Sub-agent | A worker with its own isolated context, started by the main agent |
| Hook | A callback that the SDK fires on lifecycle events, invisible to the model |

Claude Code and the Agent SDK have these same underlying primitives in common. Several of our reviewers use Claude Code, so tools, sub-agents and hooks give the whole team one set of terms for discussing the design.